Example code for Claude account login expects a token file from an identity provider, and the solo developer of a crossword-sharing app has no such file. She wonders whether she can use the feature at all.

A client assertion, the short-lived JWT in that file, is only one way to work with Sign in with Claude, which is in beta. What to send depends on the app:

| App | What it does |
|---|---|
| Uses a client assertion | Sends `client_assertion_type` and `client_assertion` |
| Has a client secret | Sends `client_secret` in place of both fields |
| Public client | Leaves out both fields |

A public client has no client assertion, so it also drops the function that reads the assertion file named by `CLIENT_ASSERTION_FILE`. With a client secret, she swaps the two fields for one.